**Need stronger isolation than subagents give. Options?**

One part of my Claude Managed Agents workflow reads outside text and another holds a credential that can change records.

**Answer:** Run them as two sessions, each with its own environment and its own vault. Your application sits between them and passes only fixed fields, such as an order ID, rather than free text.

This is stronger than dividing the work among agents in one multiagent session. In Managed Agents (beta), agents in the same session share the sandbox, the files in it, and the vault credentials. Only their tools and conversations are separate. With two sessions, the reading side and the acting side no longer share those resources.